# Code review: a platform-to-model lookup for Claude Fable 5.2 and Claude Mythos 5.2

The pull request adds this Python helper, meant to return a model ID for each platform that the service deploys to:

```python
PLATFORMS = ["claude_api", "platform_on_aws", "bedrock",
             "gcp_anthropic", "gcp_google", "foundry"]

def model_id(platform, family):
    return f"claude-{family}-5-2"  # family: "fable" or "mythos"
```

**What is right.** For Claude Fable 5.2, `claude-fable-5-2` is correct on the Claude API (available to all customers), Claude Platform on AWS, Claude Models on Google Cloud (Anthropic managed and Google managed), and Claude in Microsoft Foundry.

**Blocking: Amazon Bedrock.** Bedrock takes an inference profile ID, such as `global.anthropic.claude-fable-5-2` or `global.anthropic.claude-mythos-5-2`. It serves both models on the `bedrock-runtime` endpoint only, so check the endpoint setting as well.

**Blocking: an unlisted pair.** Claude Mythos 5.2 is offered on the Claude API, Amazon Bedrock, both Google Cloud offerings, and Foundry. Claude Platform on AWS is not among its platforms.

```python
def model_id(platform, family):
    if family == "mythos" and platform == "platform_on_aws":
        raise ValueError("Not a listed platform for Claude Mythos 5.2")
    if platform == "bedrock":
        return f"global.anthropic.claude-{family}-5-2"
    return f"claude-{family}-5-2"
```

**Add two comments.** A correct `claude-mythos-5-2` string grants nothing by itself, because the model is limited on every platform to organizations verified through Anthropic's verification programs. The `foundry` entry should also record that Claude in Microsoft Foundry runs both models on Anthropic infrastructure.